**Q: What will I actually see at the end of a clinical-note-extract run?**

A report with one row for every (note, field) pair, laid out as:

```
note_id | field | value | presence/temporality/experiencer | span | check
```

Underneath comes a completion summary. It counts fields requested, populated and null, and for each `check.kind` (the type of validation a field uses) it shows what passed and what was flagged. Any terminology `via`, the name of a lookup connector, that had no connector available is named. The skill, part of the healthcare plugin in anthropics/healthcare, tells Claude never to let a failed check or an unverified span pass silently.